Not every handler in the Zoom Video SDK for Web receives an object: three caption events hand over a bare boolean. When the host disables captions, the boolean `isDisabled` arrives through `caption-host-disable`. When the language is locked or unlocked, `isLocked` arrives through `caption-language-lock`. When captions are enabled or disabled, `isEnabled` arrives through `caption-enable`. The events reference of the Zoom plugin in anthropics/knowledge-work-plugins lists all three under live transcription.

```javascript
client.on('caption-host-disable', (isDisabled) => console.log(isDisabled));
client.on('caption-language-lock', (isLocked) => console.log(isLocked));
client.on('caption-enable', (isEnabled) => console.log(isEnabled));
```